A provisioning script for an event-ticketing platform exits with code 1, so the developer reruns it and later finds two identical agents. The culprit is a typo in this `ant` CLI command for the Claude API's beta agents resource:

```bash
ant beta:agents create --name "My Agent" \
  --model '{id: claude-opus-5-6}' --transform idd
```

`--transform` reshapes output with a GJSON path. When that path matches nothing in a response body, the command prints an error and the body to stderr, writes nothing to stdout, and exits with code 1. The request has already been sent by then, so a create or change still takes effect. This applies to commands returning one resource and to list commands run with `--format raw`. The developer should read the body on stderr before retrying, and correct the path to `id`.